**Q: The `[1m]` on my model name disappeared in Claude Code. My scripts still pass model IDs with `[1m]` at the end. Do I have to strip it out?**

There's no need. In version 2.1.311 (October 26, 2026), Claude Code dropped the `[1m]` suffix, along with its label, from model names and IDs, but only on models where the suffix makes no difference. If it vanished from yours, the suffix had no effect on that model. Claude Code kept accepting it as input, so scripts that include `[1m]` in a model ID continue to work. The removal didn't extend to models on which the suffix does have an effect.